**I've built OAuth integrations for other services, and my habit is to pin down who is authorizing whom before I look at grant types. Does the Zoom plugin's auth skill for Claude agree with that order?**

It does. The `/setup-zoom-oauth` skill in the partner-built Zoom plugin, found in Anthropic's knowledge-work-plugins repository, lists the reverse order among its common mistakes: "Picking a grant before clarifying the actor and tenant model."

The skill's workflow is arranged to avoid that mistake. Its first step is to determine the app model and who is authorizing whom, and choosing the correct grant flow is the second step. For a Zoom app, then, the actor and tenant model should be settled first, and the OAuth grant selected afterward.